A custom UI for a Zoom Meeting SDK Web app is meant to wait until joining and starting meetings is stable. Until then, the default or full UI is the one to choose. This ordering is advised by the partner-built Zoom plugin for Claude, in the anthropics/knowledge-work-plugins repository, where the Meeting SDK Web 5-Minute Preflight Runbook lists it within its opening step, "Confirm Integration Surface".